Code Review re-reviews changed in Claude Code 2.1.305. A re-review, meaning a later review that follows an earlier one, no longer opens with LGTM while earlier blocking findings are still open. Anthropic's Claude Code changelog lists this among that release's changes under the Code Review label.